**Q: I'm mapping org-wide events from the Claude activity feed to dashboard labels. What do the capability, ban, billing and setup types mean?**

These organization-level types are among those accepted by `activity_types[]` on the Claude Compliance API's `GET /v1/compliance/activities` endpoint:

- `org_capability_grant_added` and `org_capability_grant_removed`: a capability grant was added to or removed from a workspace, a role, or a cloud account linked in the Verification Portal.
- `org_analytics_api_capability_updated`: the organization's `analytics_api` capability was enabled or disabled.
- `org_ban_appeal_submitted`: a member asked Anthropic to review a ban on the organization.
- `org_bulk_delete_initiated`: organization bulk deletion was initiated.
- `invoice_collection_method_updated`: the invoice collection method was changed.
- `managed_organization_setup_completed`: setup of a managed (AWS Marketplace) organization was completed.